A chart, table, or stat card that appears directly in a Claude conversation, accompanied by a short write-up of the main trend or numbers, is what an Enterprise plan user gets from analytics chat. The visual can be expanded, drilled into, and exported. To produce it, Claude finds the supported query nearest to your question and runs it on pre-aggregated usage data for your organization. Newcomers can pick a suggested prompt from the chips under the input box, the quickest way to learn what can be asked, and refine from there.